**My `.env` isn't in the worktrees Claude Code makes. Which setting copies it?**

I've been going through every option under `worktree` in settings.json and can't find one for copying files. The `.env` is gitignored, if that matters.

You can't find it because copying isn't done through a setting. To have gitignored files such as `.env` copied into new Claude Code worktrees, add a file named `.worktreeinclude` to your project root.

The `worktree` settings object covers other things: `baseRef`, `symlinkDirectories`, `sparsePaths`, `bgIsolation`, and `location`. The closest-looking one, `symlinkDirectories`, symlinks directories from the main repository. For copying gitignored files, use `.worktreeinclude` instead.